Three pieces of information can accompany each security control: the value it is set to now, the value Anthropic recommends where a recommendation exists, and a link leading to the place where the setting is changed. Claude Enterprise presents controls this way in the security center, the Organization settings page that launched in beta on November 5, 2026.